Before each commit, a mobile developer named Sara lists her modified files by hand and asks for a review. She would like a Claude Code slash command that gathers that list itself.

The "Standard Command" example in the plugin-dev plugin's frontmatter reference covers this case by combining a description with tools:

```markdown
---
description: Review Git changes
allowed-tools: Bash(git:*), Read
---

Current changes: !`git diff --name-only`

Review each changed file for:
- Code quality
- Potential bugs
- Best practices
```

In the frontmatter, the YAML block between the `---` lines, `allowed-tools` specifies which tools the command can use. `Bash(git:*)` limits Bash to git commands, and `Read` is listed beside it. The body uses inline bash execution, written as an exclamation mark followed by a command in backticks. Here !`git diff --name-only` embeds the list of changed files in the prompt, so Sara no longer has to paste it.